# Runbook: moving a key from body to header while a session is running

Imagine a service that has accepted its API key in a JSON field and now also accepts it in a header. A long Claude Managed Agents session calls it with an `environment_variable` vault credential: the sandbox holds an opaque placeholder, and the secret is substituted at egress in the locations that `injection_location` enables. The credential was created with `{"body": true}`. On create an omitted field defaults to `false`, so it is body-only.

Order matters, because each update reaches the running session on its next operation.

**Step 1: enable the header.** Update `injection_location` with:

```json
{"header": true}
```

On update, fields merge individually, so `body` stays `true` and both locations are active. The same object on a create would have produced a header-only credential.

**Step 2: switch the client.** Change the sandbox code to send the placeholder in the header and stop including it in the body.

**Step 3: disable the body.** Update `injection_location` with:

```json
{"body": false}
```

`header` keeps its value, and the credential is header-only from the session's next operation onward.

| After | `header` | `body` |
|---|---|---|
| Create | `false` | `true` |
| Step 1 | `true` | `true` |
| Step 3 | `true` | `false` |

**If step 3 comes before step 2:** the client still sends the placeholder in the body, where it is no longer substituted and is not stripped either. The service gets the literal placeholder and answers with its own authentication error.

**If step 3 comes before step 1:** both locations would be disabled, and the update returns 400.